**Claude Code `distinct_session_count`**

`claude_code_metrics.core_metrics.distinct_session_count` is the number of distinct Claude Code sessions for a user, returned by `GET /v1/organizations/analytics/users` (Claude Enterprise plan, `read:analytics` scope). On aggregated rows and in date-range mode, which `starting_date` turns on, the value is produced by summing the per-day distinct counts. A Claude Code session essentially never spans a UTC day, so that sum is in practice the true distinct count.